An automated test for a board-meeting briefing tool asserts that `response.diagnostics is None` and concludes that the prompt prefix is stable. The test passed even after a refactor dropped a request argument, which made the developer suspicious.

The suspicion is right. With cache diagnostics on the Claude API, the `diagnostics` field of the response `Message` is `null` (`None` in the Python SDK) in three cases: the request omitted the `diagnostics` object, `previous_message_id` was `null` on a first turn with nothing to compare, or nothing diverged before the last breakpoint (the last `cache_control` point). Only the third case says anything about stability.

So the test should make two calls, sending `diagnostics={"previous_message_id": None}` first and `diagnostics={"previous_message_id": r1.id}` second, where `r1` is the first response. It should verify that the argument was sent and assert on the second response only.